A product designer named Kwame follows one launch through chat threads, emails and shared documents. Summaries that list all the chat, then all the email, force him to piece the story back together himself.

The digest skill in Anthropic's Enterprise Search plugin is written to avoid that. It produces a summary of recent activity across connected tools, and it instructs Claude to group by topic or project, not by source. Its stated reason is that "users care about what happened, not where it happened."

Related activity from different tools is merged under one heading, with each line still attributed. The skill's own example includes these lines, where `~~chat` and `~~email` are placeholders for the connected tools:

```
## Project Aurora
- ~~chat: Design review thread concluded — team chose Option B (#design, Tuesday)
- ~~email: Sarah sent updated spec incorporating feedback (Wednesday)
```

Kwame would read his launch as one block.